**`client.beta.messages.create` for adding an MCP server mid-conversation (Python)**

In the Python SDK, `client.beta.messages.create` sends the Claude Messages API request that adds an MCP connector server after a conversation starts, a beta feature. This call to Claude Opus 5.6 passes both beta headers, lists the server in `mcp_servers`, keeps the regular tool `get_weather` in `tools`, and places a system message with a `tool_addition` block after the user turn.

```python
client = anthropic.Anthropic()

response = client.beta.messages.create(
    model="claude-opus-5-6",
    max_tokens=1024,
    betas=["inline-tools-2026-09-15", "mcp-client-2026-09-15"],
    mcp_servers=[
        {
            "type": "url",
            "url": "https://mcp.example.com/calendar",
            "name": "calendar",
            "authorization_token": "YOUR_TOKEN",
        },
    ],
    tools=[
        {
            "name": "get_weather",
            "description": "Get the current weather for a location.",
            "input_schema": {
                "type": "object",
                "properties": {
                    "location": {"type": "string", "description": "City name"},
                },
                "required": ["location"],
            },
        },
    ],
    messages=[
        {"role": "user", "content": "What is on my calendar tomorrow?"},
        {
            "role": "system",
            "content": [
                {
                    "type": "tool_addition",
                    "tool": {
                        "type": "tool_definition",
                        "definition": {
                            "type": "mcp_toolset",
                            "mcp_server_name": "calendar",
                        },
                    },
                },
            ],
        },
    ],
)
```